Logs from a service calling Claude Opus 5.5 might show most responses with `"speed": "fast"` in `usage`, and then a run of `429` and `529` errors during a traffic spike. The first pattern marks requests that a supported model served at fast speed. The second is what comes back when a request goes over a rate limit, a ramp limit, or available capacity. Both are expected outcomes of Claude fast mode, which the service enabled by sending `speed: "fast"`.